How to cut Claude's reasoning depends on which Claude Platform product runs the work. In Managed Agents thinking is always on, so the available control is lowering effort on the agent's model. An answer with no up-front reasoning at all requires a direct call to `/v1/messages`, a model that permits it, and the `thinking` parameter with its `type` set to the value that model accepts, such as `"between_tools"` for Claude Sonnet 5.5 at `high` effort or lower. That Messages API feature is called turning off thinking.